A contractor building a recipe-costing agent for a catering firm wants Sonnet 4.6 to do the work and Opus 4.6 to give guidance. A request has one top-level `model` field, so he is unsure where the second model goes.

With the Claude Platform's advisor tool, introduced in beta on April 9, 2026, the top-level `model` is the executor, which runs the task. The advisor, which it consults, is declared as an entry in the `tools` array of the Messages API request. Anthropic's example:

```python
response = client.messages.create(
    model="claude-sonnet-4-6",  # executor
    tools=[
        {
            "type": "advisor_20260301",
            "name": "advisor",
            "model": "claude-opus-4-6",
            "max_uses": 3,
        },
        # ... your other tools
    ],
    messages=[...]
)
```

The entry has its own `model` field naming the advisor, and `max_uses` caps advisor calls per request, here at 3. The beta also needs the header `anthropic-beta: advisor-tool-2026-03-01`.